Granular scopes are the newer type of Zoom OAuth scope, and the partner-built Zoom plugin's OAuth skill gives their format as four colon-separated parts:

```
{service}:{action}:{data_claim}:{access_level}
```

The `service` is the API category, such as meeting, user or recording. The `action` is the operation, such as read, write or delete. The `data_claim` is the specific data type, such as meeting, participant or invite_links. The `access_level` is the scope of access, such as user, admin or account.